`small-business:<name>` is the form in which the manifest of Anthropic's Small Business plugin registers a connector. When an owner also has their own connector for the same product, the two entries count as one, and a gate (a skill's connector requirement) opens if either entry is authorized. A shared file, `connector-call-shapes.md`, collects the parameter shapes that connectors require and that tool descriptions do not make obvious; a skill reads a connector's row there before first calling it.